A developer-relations writer at a startup selling appointment-booking widgets keeps a snippet in four languages that shows customers how to list Claude models with a beta turned on. Customers who installed SDKs for Claude API version `2026-10-21` report that the snippets are out of date.

In those SDKs the non-beta Models methods don't take `betas`, the list of names sent as the `anthropic-beta` header. The argument keeps its form, and the call moves to the beta namespace:

```python
page = client.beta.models.list(betas=[beta])
```

```typescript
const page = await client.beta.models.list({ betas: [beta] });
```

```ruby
page = client.beta.models.list(betas: [beta])
```

```php
$page = $client->beta->models->list(betas: [$beta]);
```

These are Python, TypeScript, Ruby and PHP in order, and `beta` holds the beta's name. The methods return `BetaModelInfo` in place of `ModelInfo`, which is worth a note beside each snippet.